An office administrator named Yuki watches a chat channel where staff ask how to book travel, request software or file expenses. Most answers are already written down somewhere on the intranet, so her day consists of pasting links.

For a developer who wants to take this off her plate using the Agent SDK workshop (anthropics/agent-sdk-workshop), the fitting suggestion is the Internal help desk. The workshop describes it as an agent that routes employee questions against internal docs.

Its recipe is short. The tool categories are `knowledge` and `memory`, and the sub-agents are `classifier` and `researcher`. Because the Internal help desk sits among the ideas that work with the workshop's existing tool library, the developer does not have to add any tool to get started.